**The `/v2` in the import path**

*Question from a returning user:* From memory I typed `github.com/anthropics/anthropic-sdk-go` and `.../anthropic-sdk-go/toolrunner` at the top of my file. A colleague says both are wrong. What should they be?

*Answer:* Your colleague is right: the Anthropic Go SDK's import path has a `/v2` suffix, and it comes before the subpackage name.

```go
import (
    "github.com/anthropics/anthropic-sdk-go/v2"
    "github.com/anthropics/anthropic-sdk-go/v2/toolrunner"
)
```

The first line gives you the `anthropic` types, for example `anthropic.BetaTool` and `anthropic.BetaToolRunnerParams`. The second gives you the helper that builds tools for the tool runner, `toolrunner.NewBetaToolFromJSONSchema`. The tool runner, which handles Claude's tool use loop automatically, is in beta.